Near the end of a cleanup, a developer on a chess-training site has three sandbox items left: a process started with `ANTHROPIC_ENVIRONMENT_KEY`, a setup script that stores a credential in a vault, and an end-of-day report call whose result the agent never reads.

In Claude Managed Agents (beta), each has a home outside the `limited` cloud sandbox. `ANTHROPIC_ENVIRONMENT_KEY` is a self-hosted worker credential, and the self-hosted worker should run on the site's own infrastructure.

The other two fall under the catch-all rule. A call that the agent doesn't need during the session, that doesn't pass work between agents and that doesn't come from a worker should be made from the developer's own machine, CI or servers. Calls that save vault credentials are explicitly included. The old vault credential shouldn't be archived or deleted from the sandbox to replace it, since a failed save would leave it unusable.